**Similarity between Voyage embeddings**

Voyage embeddings, the vectors from Voyage AI used for retrieval in the Claude Cookbook RAG guide (July 2, 2024), are normalized to length 1. According to that guide's evaluation set, the similarity of two such vectors can be computed with either dot product or cosine similarity, and the normalization makes the two methods equivalent. In Python with NumPy, where `a` and `b` are Voyage embedding vectors:

```python
import numpy as np

dot = np.dot(a, b)
cosine = np.dot(a, b) / (np.linalg.norm(a) * np.linalg.norm(b))
# both norms are 1, so dot and cosine match
```